Noah looks after the network at a mid-sized company. While debugging a connection problem, he noticed that big requests from Claude Code to api.anthropic.com were arriving compressed, including from laptops where telemetry had been switched off. He wanted to test whether uncompressed requests behaved differently.

This came from Claude Code 2.1.300 (October 14, 2026), which changed large requests to api.anthropic.com to use gzip compression even when telemetry is disabled. Turning telemetry off therefore no longer keeps those requests uncompressed.

An environment variable turns the compression off:

```bash
export CLAUDE_CODE_GZIP_REQUEST_BODIES=0
```

Noah sets it on one test machine, starts Claude Code from that shell, and compares the traffic against a machine that still sends gzip-compressed requests.